An `ssh:` line that shows a path without the `%LOCALAPPDATA%` variable points to a missing file: the user has no `.exe` file at that path. This applies to Claude Desktop 4.4212.0 or later on Windows, when `sshClientPath` names a per-user OpenSSH client such as `%LOCALAPPDATA%\Programs\Git\usr\bin\ssh.exe`. The line is found by selecting **View details** on the "Ask your IT team to fix the configured SSH program" card, and it is the one to read if the card has no `Claude needs:` line.